A museum audio-guide chatbot glues Claude's previous reply onto the visitor's next question, so that each request has one tidy entry per exchange. After the team moves to Claude Opus 5.6, the second question always fails on the Claude API:

```text
messages.{i}.content: thinking blocks may only be in `assistant` messages
```

Claude 5 and later models, including Claude Opus 5.6, think by default. A response that includes thinking starts with a `thinking` block, which holds the reasoning done before the answer. The merge step copied that block into a `user` message, where it isn't allowed, and the API returned a 400 `invalid_request_error`.

The block goes back to the assistant message that it came from. The chatbot stops merging, keeps Claude's reply as its own `assistant` message, and sends the visitor's question in a separate `user` message.